The DataGrail plugin for Claude automates privacy operations tasks by means of agentic workflows that run within Claude. Its marketplace listing gives two examples of such tasks: data subject reporting, and syncing ticket status information into other project tools. The listing marks these as examples rather than a full list. In DataGrail's words, the result is "transforming privacy into a connected, high-impact operational system."